**`warning` versus `error` in `WorkflowOutput`**

`warning` is an optional string in `WorkflowOutput`, the object that the `Workflow` tool returns in the TypeScript Agent SDK. It carries a non-blocking heads-up, for example that local git state has diverged from the pushed branch that a cloud session will clone. It differs from `error`, which is set when the script fails its syntax check and means that the run did not start despite the launched status.

```typescript
// Excerpt of WorkflowOutput
warning?: string;
error?: string;
```